Pilots at a crop-dusting outfit dictate flight notes, and a Python service has Claude turn them into records with fixed fields. After the move to the `anthropic` Python SDK 1.x, the developer must decide which of the shape-describing arguments to touch. The deciding factor is the kind of value being passed. A helper method that receives a model class keeps working exactly as written. A raw dict must move to `output_config`, under the `"format"` key, and this applies everywhere, including on helper methods.

```python
# model class on a helper: leave untouched
output_format=Model

# raw dict, 0.x
output_format={...}
# raw dict, 1.x
output_config={"format": ...}
```

A search for `output_format` will therefore still return hits after the upgrade. Those passing a model class to a helper are correct, and any remaining dict is a missed call site.